Mei, a copywriter, has used a Claude Pro account under her work email for months. Her employer announces a Team plan with company login and says she is on the list, and she worries that she will be locked out of her old account.

When single sign-on (SSO) is enabled for a Claude organization, users with existing Free/Pro/Team/Max/Ultra accounts on the verified company domain keep access to those accounts if they are added to the SSO application. Mei has been added, so she can toggle between the Team plan account and her Pro account by clicking the profile icon with her initials in the bottom left corner. The same toggle works with Enterprise plan accounts. If she prefers a single account, she can close the personal one and bring over what can move.